**Q: Descript plugin for Claude: long recording in, short vertical clips out?**

Yes. Making social clips is one of the plugin's key features. According to Descript's listing in the Claude marketplace, it finds the strongest moments in a long recording and cuts them into vertical clips with captions and speaker cropping. The listing mentions TikTok, Instagram, and YouTube as destinations for short clips, and its tool list includes one named `create_social_clips`. A suggested prompt is "Find the three best moments in this interview and make vertical clips with captions."